Setting something on the account doesn't always mean setting it everywhere. On Amazon Bedrock, a company that serves Claude Opus 5.6 or Claude Fable models to customers outside Enterprise Frontier Safeguards (EFS) must configure data retention on its own AWS account separately in every Region it uses. Three Regions in use means three calls. The mode to choose is `aws_review`, and the AWS CLI subcommand that applies it is `put-account-data-retention`:

```bash
aws bedrock put-account-data-retention --mode aws_review --region us-east-1
```